Admins at a landscaping-software company are asked to post in a chat thread whenever they sign off on a Claude security setting or take a sign-off back. Half of them forget, and the developer who compiles the monthly timeline wants a real record.

The Compliance API's Activity Feed is that record. A sign-off is an attestation on the Security posture page in claude.ai: a person's statement of how the organization stands on a control. The feed gets an activity when someone makes, changes or clears one, showing what changed, when, and who did it. These activities are also called events. A key with `read:compliance_activities` or `read:org_audit` reads them.

One gap affects the timeline. When an attestation ends automatically, for instance at its end date, the feed records that only sometimes. Tell the admins before collecting, since the activities contain personal data.